Kenji's Rails project has its own test command, naming rules, and folder layout. He pasted all of it into the file that controls how Claude Code phrases its answers. When he switches to the built-in Explanatory style, those notes are no longer in play.

That file is an output style, which sets Claude's role, tone, and response format, and it is the wrong home for project knowledge. A project's conventions, commands, and structure belong in CLAUDE.md. CLAUDE.md holds what Claude should know about the codebase, and it stays loaded whichever output style is picked.

Kenji moves the test command, naming rules, and layout notes into CLAUDE.md and leaves only the tone and format instructions in his style. He can then change styles through `/config` under **Output style**, and the project facts remain available in every one.